**Got a 400: `The block is bound to a different conversation`. It's the same chat! All I did was drop an unused tool and shorten an old message.**

Either edit is enough to cause it. On Claude models with preserved thinking, for example Claude Opus 5.6 or Claude Haiku 5.5, each thinking block is tied to everything that preceded it: `system`, `tools`, and all earlier messages. The Claude API verifies this with the prefix check. Removing a tool changes `tools`, and shortening an old message changes the history, so thinking blocks that come later fail the check and the request can get that 400. Make your request builder append-only: add new messages at the end and never alter what was already sent.